`bypassPermissions` is the Claude Code permission mode that runs everything without asking, with a few exceptions. It is meant for isolated containers and VMs only. Deny rules, the permission rules that block specific tools, still apply in this mode. The exceptions are actions that no mode auto-approves, such as tools that require user interaction and tools matched by an explicit ask rule in most cases.